**Q: Why would defining tools inside messages protect Claude's earlier reasoning? A changed tool is a changed tool, surely.**

What matters is where the change lands. With preserved thinking on the Claude API, a replayed `thinking` block is checked against the conversation that came before it, and that earlier part must be unchanged. The `inline-tools-2026-09-15` beta makes tool changes append-only: `tools` stays as first sent, and each addition, redefinition (`tool_addition`) or withdrawal (`tool_removal`) arrives in a new `role: "system"` message. Nothing already sent moves, so earlier thinking keeps verifying.

The protection ends if you reach backward. Rewording a definition message that was already sent, or deleting it, is an edit like any other. To correct a definition, append a new `tool_addition` under the same name, which replaces the tool from that message on.